**Mythos Preview with a thinking budget on AWS?**

*Claude Mythos Preview accepts `budget_tokens` on the Claude API, so Claude Platform on AWS should too, right?*

Don't count on that. For Claude Mythos Preview, extended thinking is listed on one platform only: the Messages API of the Claude API, with available status. Extended thinking is the mode in which a request sets `thinking.type` to `"enabled"` and gives Claude a token budget for reasoning.

Claude Mythos Preview is absent from the extended thinking support lists for Claude Platform on AWS, both Amazon Bedrock offerings, Claude Models on Google Cloud and Microsoft Foundry. On Claude Platform on AWS, the models with available status are Claude Opus 4.5 and Claude Haiku 4.5.